**My Claude Admin API calls worked fine earlier in this shell and now everything returns 401. I thought the CLI refreshed the token for me?**

Not the copy in your environment. The `org:admin` access token that you exported to `ANTHROPIC_AUTH_TOKEN` is short-lived, and nothing renews the value in that variable. Start by running the export again, which obtains a new token if the previous one has expired:

```bash
export ANTHROPIC_AUTH_TOKEN=$(ant auth print-credentials \
  --profile admin --access-token)
```

Should the 401 responses continue, sign in once more using exactly the `ant auth login` command you used originally, for example `ant auth login --profile admin --admin`, and then repeat the export.